"Where do I switch on picture support?" a birdwatching app's developer asks after searching for a toggle. Users want to attach a photo from the feeder and ask what species it might be, and she assumes that needs a special model or setting.

It needs neither. Vision, Claude's ability to take images as input, is available on every Claude model, and it is always on in both the Messages API and Claude Managed Agents. She adds an `image` content block to the user message, preferably before the question text, and keeps the model she already calls.

The platform still matters. Amazon Bedrock, Amazon Bedrock (bedrock-runtime), and Claude Models on Google Cloud (Google managed) take base64 sources only, so on those the photo must be encoded and embedded in the request body instead of passed as a URL or a Files API `file_id`.